An engineering manager has read Anthropic's blog post "How Anthropic runs large-scale code migrations with Claude Code" and wants working materials for moving her team's large codebase into another language. The companion to that post is the Claude Code Migration Kit, in the GitHub repository anthropics/code-migration-kit-with-claude-code. It is a starter kit for running large-scale language migrations with Claude Code, and it holds the prompts, templates and scripts behind the process that the post describes.

She should plan around its status before she depends on it. The repository labels itself reference code and is not actively maintained. Its issues and pull requests are not monitored, so she cannot count on anyone reading a bug report or a patch that her team submits.